"What do I pass in, and what do I get back?" Bogdan asks while adding route announcements to a Go tool for a school-bus dispatcher. His first draft supplied only the question and expected one result.

In the Anthropic Go SDK, a Messages API request goes through `client.Messages.New`, which accepts two arguments. A context comes first; the Claude API quickstart uses `context.Background()`. Second is an `anthropic.MessageNewParams` struct carrying `Model`, `MaxTokens` and `Messages`. Two values come back, a message and an error.

```go
client := anthropic.NewClient()

message, err := client.Messages.New(context.Background(), anthropic.MessageNewParams{
	Model:     anthropic.ModelClaudeOpus5_6,
	MaxTokens: 1000,
	Messages: []anthropic.MessageParam{
		anthropic.NewUserMessage(anthropic.NewTextBlock("Write a notice that Route 12 is ten minutes late.")),
	},
})
if err != nil {
	log.Fatal(err)
}
```

As in the quickstart, the `log.Fatal(err)` check sits ahead of any code that reads `message`, so Bogdan's program deals with a non-nil error before it looks at the reply.